Diego has copied his company's Claude Code policy file to a test laptop. Three hundred more machines are waiting, and he doesn't want to discover after the push that a typo in the path made the whole rollout useless.

The check is the `/status` command. On that one machine, Diego opens Claude Code in a terminal and runs `/status`. When `managed-settings.json` applies, the output lists it as a setting source:

```text
Setting sources: Enterprise managed settings (file)
```

Seeing that line means Claude Code has picked up the managed settings file, and Diego can roll it out to the rest of the fleet. If the file isn't listed, he should hold the rollout and work out why the policy isn't in force on the test laptop first.